**Pane (Claude Code mods)**

A pane is an area that a Claude Code mod opens and draws its elements in. It takes one of two forms, depending on the terminal. In a wide fullscreen terminal, the pane is a sidebar beside the transcript. In any other case, it is a framed region above the prompt. A mod's JavaScript handler opens one with `$.ui.open`, where `$` is the first argument that the handler receives:

```javascript
await $.ui.open({ id: 'gallery', focus: true, closeOnEscape: true })
```